The only programmer at a small tea importer has no agent yet. He would like a starting project that suits the systems he already uses, and he wants to see the plan before any files appear.

The `/scaffold-commerce-agent` command in commerce-builder, the Claude Code plugin from the anthropics/commerce-agents repository, works in that order. It interviews him about his stack, plays the plan back to him, and then scaffolds the project on the repository's reference packages. He can ask for a shopping agent, which customers use in the business's app, a merchant agent, which staff use for the back office, or both.

```text
/scaffold-commerce-agent
```

The command leaves backend methods as stubs, and wiring them is his next task. It also records what it learned in his project's `CLAUDE.md` under `## Commerce agent decision record`, so that later commands need not ask again.